**Three rules for handling stream previews**

Since a preview is only speculative, a client needs rules for letting it go. An errored `span.model_request_end` throws away the open snapshot. Attaching in the middle of generation yields an orphan `event_delta`, and the client drops it. The arrival in the event log of a buffered `agent.message` sharing the snapshot's id retires that accumulator snapshot. These are the preview invariants of the road trip planner, the Claude Managed Agents chat in anthropics/claude-quickstarts.